**Where do I set the scopes for terminal login on self-hosted Claude Managed Agents, and can each identity provider have its own login app?**

The scopes go in `login_scopes`, a field of an `auth.issuers` entry in the server's settings file. It lists what the login requests and defaults to `[openid]`. The field needs `login_client_id`, which is the client ID of the application that terminal login uses.

```yaml
auth:
  issuers:
    - name: staff
      issuer_url: https://login.example.com
      audiences: [cma-server]
      roles:
        - group: engineers
          role: developer
      login_client_id: terminal-login-app
      login_scopes: [openid]
```

Separate login apps per provider aren't possible. The server can accept tokens from several OpenID Connect issuers, but only one entry can set `login_client_id`, which has no default.